The platform team at a logistics software company keeps its reading notes in Notion. A developer there generates a weekly summary of industry posts, then copies it by hand into a new page. He would like the agent to reach the workspace directly.

The Field monitor quickstart for Claude Managed Agents connects to Notion by declaring an MCP server, an external service whose tools the agent can use. The declaration goes under `mcp_servers` in the YAML frontmatter of the agent definition:

```yaml
mcp_servers:
  - name: notion
    type: url
    url: https://mcp.notion.com/mcp
```

The entry has three keys. `name: notion` is the label that the agent's tool list refers to, `type: url` marks a server reached by address, and `url` gives that address. The template pairs this with a `tools` entry of `type: mcp_toolset` and `mcp_server_name: notion`, and its instructions end by writing the digest to Notion.